**`--hooks-dir` on a Claude Code self-hosted runner**

Self-hosted runners that use `--hooks-dir` were subject to a breaking change in Claude Code 2.1.345 (December 10, 2026). If the folder named by that flag hung or returned errors for 60 seconds, startup could now fail. The failure could hit the runner itself, or it could hit an individual session.